**We upgraded the self-hosted Claude Managed Agents server Helm chart to enable the egress gateway. Now Prometheus can't scrape the server, and our restriction on the API port seems to be ignored. What happened?**

That upgrade adds a network policy over the servers' pods, and it explains both symptoms.

The policy closes port 9464, the metrics port. To let Prometheus back in, set `server.telemetry.prometheus.scraper.namespace` in `cma-server-values.yaml` to the namespace where Prometheus runs.

On port 8400, the API's port, the policy admits every source. Network policies are additive: one policy that admits a connection is enough to let it through, so your stricter one stops having an effect. To preserve your limit, use `egressGateway.ownAPIPortPolicy: true`; in that case, Prometheus is allowed through your own policies instead of `scraper.namespace`.